**Following a redirect is no way around a domain list**

A page that forwards to another address gains no exemption in Claude Managed Agents (beta header `managed-agents-2026-04-01`). Once an organization defines allowed or blocked domains for web fetch, the destination of a redirect faces the same two checks as the starting address: the organization's list, configured on the Capabilities page of the Claude Console, and the agent's own `allowed_domains` or `blocked_domains`. Clearing those checks with the first URL is not sufficient. The tool subject to this rule is `web_fetch`.